Get Review Item is the endpoint of the Claude Platform's beta Compliance API that returns a message Anthropic flagged for an organization to review. What comes back includes the message's request and its response.

```
GET /v1/compliance/review/items/{item_id}
```

For a message that was recorded with a user profile, the caller sends that profile's ID in the `anthropic-user-profile-id` header.